An analyst at a nonprofit wants to pull meeting data from Zoom with a script. Her instinct is to get an access token right away, but she doesn't yet know which web address to call, which meeting identifier to send, or how to write dates.

The `build-zoom-rest-api-app` skill in the Zoom plugin for Claude, found in Anthropic's knowledge-work-plugins repository, advises learning the Zoom REST API's design before setting up authentication. In its Quick Start Path, API design is step 2 and authentication is step 3.

The file to read is `concepts/api-architecture.md`. It covers:

- base URLs and regional endpoints
- rules for the `me` keyword
- Meeting ID versus UUID, two kinds of identifier
- double-encoding
- time formats

These topics match her open questions about addresses, identifiers and dates. Once she has read it, the path sends her on to `concepts/authentication-flows.md`.